**Q: I want to read our organization's Claude usage numbers. Which do I use: CLI sign-in, federation, App Attest, or a Developer API key?**

That list answers a different need. Every Claude API request carries a credential that tells the API who is calling, such as you or a service account. CLI sign-in, Workload Identity Federation, App Attest, and Developer API keys are the choices for calling Claude, for example to send a message, from accounts and organizations in the Claude Console (`platform.claude.com`).

Reading usage is organization management, as is inviting members, and that work uses Admin API keys and tokens. An Admin API key works with the APIs that manage and report on an organization, such as the Admin API. It can't call Claude.